What a reviewer can see in a Claude app eval report depends on which Claude API skill builder made it. Someone who needs trend charts, per-round diffs, side-channel columns, scores for all metrics, or transcripts that render tool calls and attachments needs the full viewer, `build-report.mjs`. A single static page with a per-variant summary, links out to trace files, and a sortable case table limited to the primary metric per variant, split, tags and prompt is the work of `build-report-lite.mjs`.